Amazon Bedrock's `CountTokens` API provides token counting for Claude on Amazon Bedrock (bedrock-runtime). Token counting determines how many tokens a message holds before it is sent to the model. On this platform the feature is stable and applies to the Messages API with Claude Opus 4.6, Claude Opus 4.5, Claude Sonnet 4.6 and Claude Haiku 4.5 only.